# Memory stores in the Anthropic TypeScript SDK: three nested resources

The Anthropic TypeScript SDK exposes memory stores through the beta namespace `client.beta.memoryStores`. A memory store is the top-level resource. Two resources sit beneath it, `memories` for the individual memories inside a store and `memoryVersions` for memory versions. The HTTP paths follow the same nesting, and every return type begins with `BetaManagedAgents`.

**The store.** A new store comes from `create({ ...params })`, which calls POST /v1/memory_stores and returns a `BetaManagedAgentsMemoryStore`. A GET on that collection path is `list({ ...params })`, which returns a `BetaManagedAgentsMemoryStoresPageCursor`. A single store is addressed by its `memoryStoreID`: `retrieve` sends GET /v1/memory_stores/{memory_store_id}, `update` sends POST to the same path, and both return the `BetaManagedAgentsMemoryStore`.

Deleting and archiving are separate methods. The `delete` method sends DELETE /v1/memory_stores/{memory_store_id} and returns a `BetaManagedAgentsDeletedMemoryStore`. The `archive` method sends POST /v1/memory_stores/{memory_store_id}/archive and returns the `BetaManagedAgentsMemoryStore` itself.

**The memories.** Under `client.beta.memoryStores.memories`, `create(memoryStoreID, { ...params })` calls POST /v1/memory_stores/{memory_store_id}/memories and returns a `BetaManagedAgentsMemory`. Its counterpart `list(memoryStoreID, { ...params })` calls GET on that path and returns a `BetaManagedAgentsMemoryListItemsPageCursor`.

**The versions.** Under `client.beta.memoryStores.memoryVersions`, versions are listed per store: `list(memoryStoreID, { ...params })` calls GET /v1/memory_stores/{memory_store_id}/memory_versions and returns a `BetaManagedAgentsMemoryVersionsPageCursor`. One version is fetched with `retrieve(memoryVersionID, { ...params })`, which calls GET /v1/memory_stores/{memory_store_id}/memory_versions/{memory_version_id} and returns a `BetaManagedAgentsMemoryVersion`.

In the code below, `client` is an SDK client and `params` stands for each call's own parameter object.

```ts
const store = await client.beta.memoryStores.retrieve(memoryStoreID, { ...params });
const memories = await client.beta.memoryStores.memories.list(memoryStoreID, { ...params });
const versions = await client.beta.memoryStores.memoryVersions.list(memoryStoreID, { ...params });
```